Did the server inspect a permitted call, or did it run unchecked? In Claude Managed Agents (beta), both show `evaluated_permission` as `"allow"`, so the answer lies in the event's `evaluation` object. A server check under the `auto` policy is recorded as `{"type": "auto", "evaluated_permission": {"type": "allow"}}`, without any `reason_code`, while an unchecked call is recorded as `{"type": "always_allow"}`. For older events that predate the `evaluation` field, infer the policy from the outcome: `"ask"` points to `always_ask`, and `"allow"` points to `always_allow`.